**Can a Claude message thread double as my chat history store?**

*New here. If the server remembers the conversation, can I stop saving transcripts myself?*

Keep saving them. A message thread, a beta feature of the Claude Messages API (header `message-threads-2026-08-12`), is short-lived. Its contents, which are the conversation, system prompt and tools, are held in memory and encrypted under a server-managed key. They are never written to durable storage, and they are deleted no more than 1 hour after the thread's last use. No API lets you read a thread back. When the API can no longer continue a thread, a continue request returns a 404 error with the code `thread_not_found`, and you recover by sending the full conversation in a new create request. That replay depends on your own copy.